Whenever a colleague doubts a number in the results for a farm weather-briefing app, the developer searches the run folder by case id and sends over the matching file. The app uses the Claude API and is tuned by hillclimbing: rounds of changes, each scored on eval cases.

Claude Platform's hillclimb workflow builds that lookup into an extra results page, the static HTML page beyond `report.html`. Every number leads to its evidence by link, and each cell links to its trace file where one exists. A path taken from the data is linked only if it is a regular file that resolves inside the flow directory (the directory holding the page): no symlink, no `..`, no absolute path, no URL. Transcripts from the held-out test split stay links, and the session proposing changes does not open them.